Abency's listing in the Claude marketplace makes a claim about how access is scoped: each token is limited to the user's organization, with strict isolation between brands. The original Spanish reads "Cada token está limitado a tu organización, con aislamiento estricto entre marcas." Abency is the plugin that connects Claude to a marketing agency so that all of its brands can be managed through one connection.